**Your message to a teammate stayed in the prompt box**

Claude Code keeps what you typed when a message you sent to an agent team teammate can't be written to that teammate's mailbox file, which lets you resend without retyping. A notification says `Couldn't write to @name's inbox — message not sent. Try again.` This applies when you message a teammate yourself from the lead session, which is done by entering `@name` and then the message.